For a weekend conference, an organizer's schedule agent must use the venue's MCP server, and the venue handed over one OAuth access token with nothing to renew it. The developer is tempted to fill the renewal fields with dummy text.

On Claude Managed Agents the right move is to leave them out. When only an access token exists, the `mcp_oauth` credential goes into the vault (Anthropic's managed credential store) with the `refresh` block omitted entirely:

```json
{
  "display_name": "Venue MCP server",
  "auth": {
    "type": "mcp_oauth",
    "mcp_server_url": "https://mcp.example.com/mcp",
    "access_token": "<current access token>",
    "expires_at": "2026-04-02T14:00:00Z"
  }
}
```

The `refresh` block is what enables auto-refresh, so without it nothing renews the token. The credential works until the token expires, and the agent then loses access to that MCP server. The developer should compare the expiry with the conference's closing time.